`GET /v1/organizations/spend_limits/effective` in the public beta Claude Enterprise Admin API returns status 400 for two kinds of problem. Input problems are a malformed `user_ids[]` entry, more than 100 `user_ids[]` entries, a `limit` outside 1–1000, or a bad `page` cursor. A cursor fails if it is invalid, doesn't match the current `user_ids[]`, or was issued by a different API version. Organization problems are not being on an Enterprise plan ("this endpoint is not supported for this organization type") and having usage credit billing off ("overage billing is not enabled for this organization").